**Getting listed when you build on Claude**

For a company or developer that builds on Claude, the path to a listing depends on what is being offered. A connector or plugin can be listed if it is built on MCP and Agent Skills. A Claude-powered product goes through an application to be listed. Appearing as a service partner comes from joining the Claude Partner Network. Anthropic describes these as the options for builders in Claude Marketplace, its single place for connectors and plugins, Claude-powered agents and products, and service partners.